Skill 9, the Meta-Framework of the scientific-problem-selection skill in Anthropic's bio-research plugin (knowledge-work-plugins repository), judges its success at three horizons. Immediate indicators are clearer vision, honest risk assessment, contingency plans, compelling communication materials, alignment of project and values, and confidence in the problem choice. At 6 months, it looks for faster major decisions, adversity handled productively, no existential crises, regular Level 2 (strategic) evaluation, and a project on track or pivoting smartly. At 2 years, it looks for published results or strong progress, dead ends avoided, multiple high-quality options at decision points, skills developed as planned, an aligned career and time well-spent, "the ultimate measure."